**Streaming block for a strict tool call never closed**

*My stream handler waits for each tool block to finish. On one Claude response that stopped early, a block stayed open, and the calls I expected after it never came. Is my parser broken?*

Probably not, since this can happen with strict tool use (`strict: true`). When a Claude response stops early, a strict tool call that doesn't match its schema is left out, and so are the calls that follow it. On a stream, the block for that call can stay open.

Write the handler so that it doesn't depend on every block closing. Read the stop reason, and run tools only when it's `tool_use`. With any other stop reason, the tool input might not match your schema.